The instagram-caption skill in the Saypage plugin for Claude writes an Instagram caption that works before the "… more" cut, the point where the text is truncated. Its marketplace listing names the parts of the caption: a first line, body, one call to action, search words and up to five hashtags. The caption often includes a "Comment KEYWORD" ask tied to a Saypage DM (direct message) automation.